A solo developer has a trip-itinerary planner built on Claude and wants to score its plans, but he does not know what he must decide first. Building an eval, a graded run of the app over example inputs, involves several key decisions:

- **Grader type:** what kind of grader scores each output.
- **Input source:** where the example inputs come from.
- **Definition of "good":** what a successful itinerary looks like.
- **Guardrails:** which ones matter for this app.

He does not have to answer these from a blank page. With `/claude-api build-eval` in the `claude-api` skill, Claude presents such decisions as concrete options through the `AskUserQuestion` tool, with its own pick listed first and labelled "(Recommended)". He can accept the defaults in seconds, or override the one he cares about, such as what counts as a good itinerary.